# Worked example: finding where a slow Claude Code turn spent its time

A developer has Claude Code's beta tracing enabled, talks directly to the Anthropic API, and leaves `ANTHROPIC_BASE_URL` unset. One turn felt slow, so she opens its trace.

**Step 1: split the tool time.** The longest span is a `claude_code.tool` span for the Agent tool. It has two children. `claude_code.tool.blocked_on_user`, the time awaiting a permission decision, is short. `claude_code.tool.execution`, the actual run, holds nearly all the duration.

**Step 2: descend into the subagent.** Because the Agent tool spawned a subagent, that subagent's `claude_code.llm_request` and `claude_code.tool` spans are nested inside this execution span. The legacy Task tool nests the same way, and in Code Mode she would look under the `REPL` tool's execution span for calls from code.

**Step 3: inspect the slow command.** One nested tool span is a Bash build script. Claude Code gave that command a `TRACEPARENT` variable containing its `claude_code.tool.execution` context, which is the default under her `ANTHROPIC_BASE_URL` setup. The script can use the value to add spans for its own stages.

**Step 4: read a redacted span.** The span doesn't show which input the tool received or what content it handled, since tool input details, tool content and prompt text are redacted by default. She sets `OTEL_LOG_TOOL_DETAILS=1` and `OTEL_LOG_TOOL_CONTENT=1` for the next run; `OTEL_LOG_USER_PROMPTS=1` would add the prompt as well.